Files API storage on Claude Platform has two ceilings. A single file may be at most 500 MB, and the total storage is 1 TB per organization. The first number applies to each upload separately, while the second covers the organization's stored files taken together. Both limits concern files that are uploaded so that Messages API requests can reference them by `file_id`.